**Q: One of Zapier's tool descriptions mentions `list_enabled_zapier_actions`, but I can't find that tool anywhere. Did I set something up wrong?**

Your setup isn't the cause. According to the build-connector skill's Zapier reference in Anthropic's Small Business plugin, `list_enabled_zapier_actions` is an old name that Zapier's own tool descriptions sometimes still mention, and that tool no longer exists. The reference says to use `inspect_zapier_actions` instead. That tool on Zapier's MCP server inspects the currently enabled apps and actions and resolves the exact schema of an action before it is executed.